**`api/zoom-token/route.ts`**

`api/zoom-token/route.ts` is the example backend endpoint in the Zoom plugin for Claude that issues tokens for the Zoom Video SDK UI Toolkit. It imports `KJUR` from the `jsrsasign` library, signs the JWT payload with HS256 using `process.env.ZOOM_VIDEO_SDK_SECRET`, and returns the result as `{ signature: token }`.

```typescript
import { KJUR } from 'jsrsasign';

const token = KJUR.jws.JWS.sign(
  'HS256',
  JSON.stringify({ alg: 'HS256', typ: 'JWT' }),
  JSON.stringify(payload),
  process.env.ZOOM_VIDEO_SDK_SECRET
);

return Response.json({ signature: token });
```

Here `payload` is the object of JWT claims that the endpoint builds earlier in its `POST` handler.